An attestation activity might arrive with `review_date` set to `null`, or without it. In either case the Open Cybersecurity Schema Framework (OCSF) 1.6.0 event leaves out `entity.data.review_date`, and the same rule applies to any absent or `null` field on Anthropic Compliance API Security posture activities. Fields with no OCSF attribute, unfamiliar ones among them, are not dropped. Store them with the names that they have in the Activity Feed, inside the `unmapped` object.